At a small architecture firm, the office manager, Dana, also serves as the Claude admin. She wants employees linked to their work apps without separate logins, but the firm has never set up single sign-on in Claude, and she assumes that this rules it out.

Claude auto-connect, generally available on eligible Team and Enterprise plans, needs no identity provider and no single sign-on in Claude. It connects members to a supported app on first use by matching their email to an account there. Dana enables it by choosing Claude as the identity source for a supported connector, the link between Claude and a particular app.

The choice is made separately for each supported connector, so enabling two apps means choosing Claude as the identity source twice. Each app's own requirements still apply, and Dana has to take those into account app by app.